A developer at a recipe-app startup moved her self-hosted Claude Managed Agents server to a new cloud provider for model calls. She added the credential to `.env`, restarted the Docker Compose stack, and found that the server still lacked the new variable.

A restart doesn't reread `.env` or `docker-compose.yml`. After changing either file on Docker Compose, run this instead of restarting:

```bash
docker compose up -d
```

The destination of model calls is called the inference provider, and changing it takes four steps:

1. Put the provider's `inference` settings in the server's settings file.
2. Give the server that provider's credential.
3. Restart the servers. On Docker Compose, use `docker compose up -d` if step 2 edited `.env` or `docker-compose.yml`.
4. Check the provider.

Her mistake was in step 3: her credential change touched `.env`, so a plain restart left it unread.